Gardeners using a houseplant care app either type a question or upload a photo of a drooping leaf. In November 2024, the app's developer wanted to route every request to the Claude model that had just come out.

That plan covered only the typed half. Claude Haiku 3.5 became available on the Claude API on November 4, 2024, and at that release it was a text-only model. Questions such as "How often should I water a fern?" could go to Claude Haiku 3.5, while leaf photos could not be analyzed by it and needed a different route. The limit was tied to that period: on February 24, 2025, Anthropic added vision support to Claude Haiku 3.5, enabling the model to analyze images.